A podcast producer used AI at three points in his latest episode: research, outlining, and the show notes. The episode came out flat, and his only test, "was the episode good?", cannot tell him which of the three uses caused it.

The Description and Discernment lesson in the Claude Academy course "AI Fluency for Creative Work" explains where his standards need to sit. The course treats Process as one of three layers of a practice, alongside Product and Performance, and Process standards live at the step level. Step-level standards are what let a creator judge whether AI at a given step served the work or undermined it. The producer would therefore describe how he makes an episode step by step and write an explicit standard for each step, then check the research, the outline, and the notes separately.